**Q: Our Claude agent has a tool that a person must sign off on before it fires. I assumed the SDK tool runner is always the better choice over a hand-written loop. Is it right for this too?**

For this case, write the manual tool-use loop, in which your own code handles tool calls, tool results and the conversation. The tool runner, a beta helper in the Claude SDKs, runs tools automatically when Claude calls them. Three needs point to the manual loop instead: human-in-the-loop approval, custom logging, and conditional execution of tools. Your sign-off step is human-in-the-loop approval, so it falls under the first of these.